**Questions and answers on SPIFFE workloads and the Claude API**

These questions concern Workload Identity Federation, in which a workload trades its JWT-SVID (a signed token that carries its SPIFFE ID) for an Anthropic access token under a federation rule.

*Does `subject_prefix` parse a SPIFFE ID as a URI?*
No. The rule treats the ID as opaque text. An exact value works, and so does a prefix that ends in `*`. Anything more complex belongs in a Common Expression Language (CEL) `condition`.

*Is `spiffe://prod.example.com/ns/inference/*` an acceptable match?*
It is acceptable only if every workload registered under that path should map to the same Anthropic service account. Otherwise, stay as specific as the workload allows.

*If a rule sets `token_lifetime_seconds` to 600, does the JWT-SVID last 600 seconds?*
No. That field governs the Anthropic access token that the exchange returns, which the Anthropic SDK refreshes automatically. It does not set the JWT-SVID's lifetime.

*Is the spiffe-helper sidecar required?*
Not always. The SDK can read a file that spiffe-helper maintains, which needs the least code and is available in every SDK language. It can also use a token provider that fetches the JWT-SVID from the SPIFFE Workload API. The provider removes spiffe-helper but needs a Workload API client library in the application's language. Java applications must use the file, because the Java SDK doesn't accept a token provider.

*How does the SDK notice that spiffe-helper rewrote the file?*
The SDK reads the path in `ANTHROPIC_IDENTITY_TOKEN_FILE` on every token exchange, so each exchange uses the most recently rotated JWT-SVID. The access token is refreshed before it expires.